**`spec.operatingMode` and `spec.replicas` in `cma-dispatcher`**

`spec.operatingMode` and `spec.replicas` are the two Sandbox fields that `cma-dispatcher` can use to suspend and resume a CMA session's sandbox. The Kubernetes Agent Sandbox API version decides which applies. On `v1beta1` the field is `spec.operatingMode`, with the values `Suspended` and `Running`. On `v1alpha1` it is `spec.replicas`, where `0` means suspended and `1` means running. Suspending a Sandbox deletes its pod and keeps its volume.